A producer at a small podcast network keeps hearing from her engineers that they already use example code for building with Claude, and she wonders whether the same collection has anything for handling spoken audio. It does. The Claude Cookbooks, the GitHub repository `anthropics/claude-cookbooks`, provide code and guides for developers who build with Claude, and they include a third-party part devoted to Deepgram, a company that offers speech-to-text among other capabilities.

Her engineers can open the repository and go to this folder:

```
third_party/Deepgram
```

The `README.md` in that folder is titled "Deepgram <> Claude Cookbooks". It introduces Deepgram, points to a notebook for transcribing pre-recorded audio, and links to Deepgram's own resources for getting started.